A developer building a dental-office scheduling assistant works on a Windows laptop. He signed in to his Claude Console organization from a Linux shell on that laptop, then launched his admin script from the Windows side, and the script behaved as if he had never signed in.

On Windows, the `ant` CLI can be installed inside Windows Subsystem for Linux (WSL) with the same curl command used on macOS and Linux:

```bash
curl -fsSL https://platform.claude.com/install/ant.sh | sh
```

A sign-in made with the CLI inside WSL comes with one rule: the code has to run inside WSL as well, so that it finds the sign-in. For this developer, that means signing in with the `org:admin` scope (the scope for managing the whole organization) in WSL and starting the admin script there too.